A piano teacher has a short exercise written out as individual notes. She would like a finished recording that a student can open from a link and practise along with at home.

In the Music Generator plugin for Claude, the component meant for this request is midi-arrangement-megascenes. Its instruction reads: "Use when the person wants an instrumental arrangement of supplied MIDI notes: create the finished file with MegaScenes and give them its file link."

The condition is that the notes are supplied, because Music Generator arranges the notes it is given and has no text-to-music model. The teacher gives Claude the exercise as MIDI notes and asks for an instrumental arrangement. The component tells Claude to do two things in response: create the finished file with MegaScenes, and give her the link to that file.